Raw bytes, not JSON, are what tlog-tiles tooling reads when it builds proofs for your Access Transparency transparency log (beta) on its own. The response has content type `application/octet-stream` and splits into SHA-256 hashes of 32 bytes each. Paths need no translation from C2SP tlog-tiles: large trees use indexes written like `x001/234`, and partial tiles end in `.p/{width}`. These responses are hash tiles, fetched from the Compliance API at `GET /v1/compliance/transparency_log/tile/{level}/{index}`.